**Recognizing an environment ID in a log line**

A log from a Claude Managed Agents application might contain a string that opens with `env_`. That prefix marks the ID of an environment. Ruby code obtains such a string right after creating the environment: `client.beta.environments.create` hands back an object, and the ID is its `id` attribute, read as `environment.id`.

```ruby
environment = client.beta.environments.create(
  name: "my-dev-env",
  config: {
    type: "cloud",
    networking: {type: "limited", allow_package_managers: true, allow_mcp_servers: true}
  }
)
puts environment.id # env_...
```